**Reusing the `tools` entry format in a system message**

There is no second schema to learn for describing a tool mid-conversation on the Claude Messages API. The object you would place in the `tools` array is the same object you send later, whether it describes your own custom tool or a client or server tool that Anthropic defines. Settings such as `defer_loading` and `cache_control` carry over. It goes in the `definition` field of a `tool_definition` object, inside a `tool_addition` block of a `role: "system"` message. This requires the `inline-tools-2026-09-15` beta header and a supported model such as `claude-opus-5-6`; the beta doesn't accept computer use or browser use tools there.